The platform team at an online language school already keeps its infrastructure in Terraform. It wants the tutoring agents that it runs on the Claude API described the same way, and needs the starting file.

The Anthropic Terraform provider, currently in beta, needs three pieces in the root module:

```hcl
terraform {
  required_providers {
    anthropic = {
      source  = "anthropics/anthropic"
      version = "~> 0.3.0" # replace with the newest minor version on the Registry
    }
  }
}

variable "organization_id" {
  type = string
}

provider "anthropic" {
  organization_id = var.organization_id
}
```

The `required_providers` entry names the official provider and pins its version. The declared string variable carries the organization's ID. The `provider "anthropic"` block then reads that variable, because `organization_id` is required on the Claude API and only the provider block sets it.